At a fintech startup, Aisha runs three replicas of Claude Code's self-hosted Agent Proxy on Kubernetes. She changed the Deployment, `kubectl rollout status` printed its success message, and she is ready to send one test and call it done.

One more step comes before the test. After the success message, she lists the pods with `kubectl get pods` in the same namespace as the Deployment. She checks the proxy only once no pod shows `Terminating`, because old pods can serve requests with their old settings, secrets file, and request hook, and a check can pass on one of them.

Since she runs several replicas, a single test isn't enough either: she checks each pod by name.